**The two problems behind SEP-1330**

SEP-1330, created on 2025-08-11 for the Model Context Protocol (MCP), named two shortcomings in the `EnumSchema` that existed then, the schema describing a fixed list of values to choose from. One concerned titles: display names were attached to enumerated values in a non-standard way, through `enumNames`. The other concerned selection: enums in elicitation allowed a single choice only, and the same limit would apply to any other schema object adopting `EnumSchema` in the future. The proposal is Final and kept as a historical record.